**Should the application look up a found tool's schema?**

No lookup table, substitution step or schema injection is needed after Claude 4.5 or a later model finds a tool through tool search. As long as all matching definitions are present in the request's `tools` parameter, the Claude API supplies Claude with the complete definition by itself. The automatic step is called expansion, and what gets expanded is the `tool_reference` block that names each discovered tool.